**A rubric proposal that shows its work**

A rubric proposal presents the criteria suggested for grading a Claude-powered app. In the build-eval workflow it lists more than the criteria being kept: it also names those that were considered and left out, with a line explaining why. With both lists in view, the app owner can pull a dropped criterion back in and does not have to wonder whether it was ever considered.